The `time-config.md` file in the Claude for Manufacturing plugin has Claude ask which day a shift that crosses midnight belongs to: the day it started or the day it ended. It states that no universal convention exists and that both are in use. A wrong choice moves a whole shift of output to the wrong day, making the day look bad and the next day look good.